**Reading the before and after of a marketplace setting**

Support engineer Oskar hears that the default install behavior for the company's plugin catalog changed last week. He wants the old value and the new one, side by side.

Anthropic's Compliance API provides both. In the activity feed at `GET /v1/compliance/activities`, a `marketplace_updated` activity can carry an `updates` array, and every entry in it has three fields:

```json
{
  "type": "default_installation_preference",
  "previous_value": "available",
  "current_value": "auto_install"
}
```

`type` names the setting that changed and is either `default_installation_preference` or `unspecified`. `previous_value` holds the setting just before the change, and `current_value` holds it just after. Empty strings carry meaning: a blank `previous_value` shows that the setting had not been set, while a blank `current_value` shows that it is no longer set. Oskar should read those blanks as states rather than as missing data.